Tomás handles finance operations at a marketing agency and has been typing the same monthly cap into the Claude account of each of 80 copywriters. Every new hire means another manual entry.

On Claude Enterprise plans, group spend limits replace that routine. A group is a collection of members, such as a team or department, and a group spend limit is a per-user monthly limit that applies to every member of it. Tomás sets the amount once on the copywriters' group. Owners, Primary Owners, and custom roles with the Billing permission set to "Can manage" manage these limits in Organization settings > Usage.

His earlier work still matters, because individual limits take precedence over any group limit. Any copywriter who already has an individual spend limit stays governed by it, whatever the group's amount is.